**Q: I haven't granted any macOS permissions yet. My understanding is that I can still do the browser-only first task in the computer-use-best-practices demo. True?**

Yes. In this demo from Anthropic's claude-quickstarts repository, the macOS permissions are needed only for the desktop `computer` tool, and the first task in the `first-run` skill does not use that tool. It is fine to continue without them for now. The skill still has Claude run the permission preflight in a non-fatal mode and explain any warnings it produces:

```bash
python -c "from computer_use.preflight import check_and_warn; check_and_warn(require=False)"
```

The call passes `require=False` to `check_and_warn`, so missing permissions can be reported without blocking the walkthrough.